# Composition and reuse in structured outputs schemas

JSON Schema offers keywords that build one schema from others. Structured outputs on the Claude API, meaning JSON outputs and strict tool use (`strict: true` on tools), accept part of that set. Some rules and limits differ on Claude 5.5 and earlier models.

**Building blocks.** Every basic type is available: object, array, string, integer, number, boolean, and null. So are `required` and `default`, the latter for all supported types.

**References.** A shared shape can be defined once under `$defs` or `definitions` and reused with `$ref`. An external reference such as `'$ref': 'http://...'` is rejected with a 400 error.

**Alternatives.** `anyOf` is the keyword for a value that may take several shapes. `oneOf` and `not` both return a 400 error, and `anyOf` is the replacement for `oneOf`. An `anyOf` cannot share a schema object with keywords such as `type` or `properties`, although annotations such as `title` and `description` may sit beside it:

```json
{
  "description": "Quantity as a count or as free text",
  "anyOf": [{ "type": "integer" }, { "type": "string" }]
}
```

**Intersections.** `allOf` is supported with two exceptions, each a 400 error. One is members that conflict, for example by declaring different `type` values. The other is a list of two or more members in which any member directly contains `$ref`, `anyOf`, or `allOf`.

**Recursion.** A schema that recurses through `$defs` or `definitions` returns a 400 error. A reference to the root, `"$ref": "#"`, passes the API's check when it appears outside `$defs` and `definitions`, yet recursive schemas remain unsupported. Hierarchical data such as a tree is returned as a flat array whose items each name their parent.